**Q: Our key-cleanup script deletes Admin API keys through the Anthropic Rust SDK. I can't find that endpoint after upgrading. Was it renamed?**

It was removed. Version 0.4.0 of the Anthropic SDK for Rust, released on 2026-12-21, took out the endpoint that deletes Admin API keys. A script that called that endpoint on 0.3.0 or earlier won't find it in 0.4.0, so that step of your cleanup needs to change when you upgrade. The same 0.4.0 release also added support for Academy enrollments, which is a new API capability and unrelated to key deletion.